**Where to find lifecycle and event guidance for Zoom Virtual Agent on the web**

A developer working out the order of operations, the events and the methods for Zoom Virtual Agent in a web page can find them in a reference page called "Lifecycle and Events (Web)". It belongs to the virtual-agent skill of the Zoom plugin. That plugin, built by a partner and published in the GitHub repository anthropics/knowledge-work-plugins, gives Claude help with planning Zoom integrations, building them and debugging them when they fail.